A request such as "Generate a business development tearsheet for Palantir." asks for a one-to-two page formatted Word document about a company, filled with live S&P Capital IQ data. That sentence is the example prompt that the S&P Global Plugin's README offers for its Tearsheets skill. Using Tearsheets depends on holding a subscription to the S&P Global LLM-ready API.